Quiet on early rejections, loud on the last: that is how Python code for the fallback credit beta (`fallback-credit-2026-07-01`) treats 400 errors while retrying a refused Claude request on another model. Counting from 1 makes the final retry easy to recognize, because its number equals the length of the list. The loop header is `for index, (retry_messages, retry_token) in enumerate(attempts, start=1):`, its `try` block sends the retry and runs `break` on success, and its handler is:

```python
except anthropic.BadRequestError:
    if index == len(attempts):
        raise
```